**What Determines HD Video in Zoom Web SDKs**

The Zoom plugin is a partner-built Claude plugin for planning, building and debugging Zoom integrations. It lives at `partner-built/zoom-plugin` in Anthropic's knowledge-work-plugins GitHub repository. One of its use-case guides, HD Video Resolution, deals with reaching 720p and 1080p quality in Zoom's Web SDKs, and it names two skills as needed: zoom-meeting-sdk (Web) and zoom-video-sdk (Web).

According to the guide, four factors govern HD quality: the size of the container or viewport, network bandwidth, support for SharedArrayBuffer (SAB), and limits on concurrent streams.

The guide marks the first factor as critical. Resolution is adjusted to the size at which the container is rendered, so a container below the required dimensions causes the video to scale down automatically. Size and bandwidth are given together for each target:

| Target | Minimum container | Bandwidth |
|---|---|---|
| 360p | 480 × 270 | 600 kbps |
| 720p | 1280 × 720 (or 720 × 411 gallery) | 1.2-1.5 Mbps |
| 1080p | 1920 × 1080 | 2.5-3.0 Mbps |

SharedArrayBuffer, a browser feature, is the third factor. The guide lists it as required for sending 720p video, for Virtual Background, for gallery view with multiple videos, and for background noise suppression. Where SAB is missing, sending resolution tops out at 360p, rendering is limited to a single video, and neither virtual background nor noise suppression is available.

The last factor is a cap that the Zoom Video SDK enforces strictly. No more than 2 streams may run at 720p concurrently, and an attempt at a third results in `Errors_Wrong_Usage`. At 1080p, only one video can be rendered at a time.